**Do the lead's tool restrictions reach its teammates?**

Tool rules given on the command line to the lead of a Claude Code agent team reach teammates differently by display mode. In-process teammates are governed by the lead's live allow and deny rules, so all three flags count: `--disallowedTools`, `--tools`, and `--allowedTools`. Split-pane teammates, on Claude Code v2.1.309 or later, begin with the lead's deny rules and tool list, which come from `--disallowedTools` and `--tools`, but they never receive `--allowedTools`. Agent teams are an experimental feature switched on with `CLAUDE_CODE_EXPERIMENTAL_AGENT_TEAMS=1`.